The developer portal dashboard at claude.ai/directory/manage keeps serving a purpose after an MCP server is published in the Claude Connectors Directory. It is the place where the server was submitted for review, and once the listing is published it also displays the server's health and its usage. Submission and post-publication monitoring therefore share one dashboard.